**Q: Naming rules for Claude Code plugin slash commands?**

The plugin-dev plugin's command-development reference lists four conventions for commands bundled in a Claude Code plugin:

1. The name should be descriptive and action-oriented.
2. It should avoid conflicts with common command names.
3. Multi-word names should use hyphens.
4. Authors should consider prefixing the plugin name to make the command unique.

The fourth point is phrased as something to consider, so the prefix is a suggestion. Among the reference's own examples, `/analyze-performance` shows a hyphenated, descriptive action, and `/mylyn-sync` shows a plugin-specific prefix. By contrast, `/test` breaks the second convention because it conflicts with a common name.